**`GetPromptRequestParams` fields (MCP 2026-07-28)**

`GetPromptRequestParams` defines the parameters of a `prompts/get` request, the call with which a Model Context Protocol (MCP) client gets a prompt from a server, in specification version 2026-07-28. Two of its five fields are required: `_meta`, a `RequestMetaObject`, and `name`, a string holding the name of the prompt or prompt template. The remaining three, `arguments`, `inputResponses` and `requestState`, are optional.

```ts
interface GetPromptRequestParams {
  _meta: RequestMetaObject;
  inputResponses?: InputResponses;
  requestState?: string;
  name: string;
  arguments?: { [key: string]: string };
}
```